**Q: When someone gets proposed as an administrator during Centralized Management setup, how do I tell from the Claude Compliance API who it was and what role they're up for?**

Read two fields on the `parent_organization_centralized_management_setup_updated` activity from `GET /v1/compliance/activities`. The person is in `nominee_account_id`, an ID like "user_01HX...". It identifies the administrator who was added to the proposed administrators, removed from them, or given a different role, which matches the actions `nominee_added`, `nominee_removed` and `nominee_role_changed`. The role is in `nominee_role`, which is `admin`, `owner` or `unspecified` and gives the role the administrator is proposed for. That second field applies only to `nominee_added` and `nominee_role_changed`, so don't rely on it for a removal. Both fields are optional and can be `null`.